"50% adoption within 30 days" works as a target where "high adoption" does not, because it is specific. A well-set target also has a basis in comparable features, industry benchmarks or explicit hypotheses, and comes in two levels, a "success" threshold and a "stretch" target. It names the tool, query and time window used for measurement, and fixes the evaluation point at 1 week, 1 month or 1 quarter after launch. These guidelines for setting success-metric targets belong to the write-spec skill of Anthropic's product-management plugin.